Printing a reply from Claude in Amazon Bedrock takes a few lines of Python: build a client for a region, send one user message, and read the first text block. This example asks `anthropic.claude-opus-5-5` in `us-east-1` for up to 1024 tokens. The client class for the `bedrock-mantle` endpoint is `AnthropicBedrockMantle`.

```python
from anthropic import AnthropicBedrockMantle

client = AnthropicBedrockMantle(aws_region="us-east-1")
message = client.messages.create(
    model="anthropic.claude-opus-5-5",
    max_tokens=1024,
    messages=[{"role": "user", "content": "Write a haiku about rain."}],
)
print(next(block.text for block in message.content if block.type == "text"))
```